**Availability, performance and quality, each on its own**

Availability, performance and quality together make up overall equipment effectiveness, or OEE, and a plant's morning report prints each of them for every asset or line it computes OEE for. If one of the three is missing, the value 1.0 is not put in its place. Showing the components separately and refusing that substitution are both requirements of the OEE step in `daily-production-report`, the morning report skill in Anthropic's Claude for Manufacturing plugin.